**Q: Is spinning up a session the only way to look inside a memory store? I want to load and check content before the agent ever runs.**

No session is needed. Claude Managed Agents memory stores (beta) can be managed directly through the API, which is the way to seed a store in advance, fix a bad memory, or build a review workflow. To check what's there in Python, list from the root:

```python
page = client.beta.memory_stores.memories.list(
    store.id,
    path_prefix="/",
)
for item in page.data:
    print(item.type, item.path)
```

The call returns a page, and each item in its `data` exposes a `type` and a `path`. Results arrive in a stable order that the server defines.